One list has to hold two differently shaped entries in a Python loop for async tools on the Claude Messages API: custom tools with an input schema, and the wait tool with its `type`. Anthropic's example annotates that list with `ToolUnionParam`. Result blocks are annotated with `ToolResultBlockParam`. Those two classes, along with `MessageParam` and `ContentBlock`, are imported from `anthropic.types`.

```python
from anthropic.types import ToolResultBlockParam, ToolUnionParam

tools: list[ToolUnionParam] = [
    {
        "name": "list_packages",
        "description": "List the packages in the repository.",
        "input_schema": {"type": "object", "properties": {}},
    },
    {"type": "wait_20261101", "name": "wait", "max_wait_seconds": 600},
]
results: list[ToolResultBlockParam] = []
```